Claude Fable 5.2 and Claude Mythos 5.2 are served on Amazon Bedrock only through the `bedrock-runtime` endpoint, which hosts the `InvokeModel` and `Converse` APIs. The `bedrock-mantle` endpoint, where Claude in Amazon Bedrock offers the Messages API, doesn't serve them. AWS publishes a page titled "Endpoint availability by models" that shows which endpoint carries each model: https://docs.aws.amazon.com/bedrock/latest/userguide/models-endpoint-availability.html.